Financials, peer comps, fit analysis and integration considerations, gathered in one cleanly formatted document and sourced from S&P Capital IQ, are what a corporate development tear sheet from Claude is said to contain. The example request given for it is "Make a corporate development tear sheet on BNY Mellon". Both the prompt and the description come from the listing for the S&P Global plugin.